Each new show at a podcast network gets a Slack channel, and a producer then has to remember to add Claude by hand. The network's developer wants the show-launch script to create Claude's settings record for the channel itself.

Set Up Slack Channel in the Claude Tag API does that. The API is in beta and open to Claude Enterprise organizations only. The request requires two values, both Slack's own: the workspace ID and the channel ID. After setup, Claude Tag holds a settings record, and the channel has a `slch_` ID and appears in List Slack Channels.

Two other routes lead to a set-up channel: a person sets it up in claude.ai, or Claude is first used in it, which usually happens when someone adds Claude to the channel in Slack. If a producer got there first, the script's request returns the existing channel and applies any settings that it sends.